A labeled block of text, not JSON, is what some SPIRE versions give you when you fetch a JWT-SVID (a workload's signed identity token) to verify Claude API federation. Those versions have no `-output` flag on `spire-agent api fetch jwt`, so there is no JSON array for `jq -r '.[0].svids[0].svid'` to index. Keep the default output and extract the token line by piping it through this filter:

```bash
awk '/^[[:space:]]*eyJ/{print $1; exit}'
```